# Worked Example: Adding a New Tool to the Computer Use Demo

A developer wants to contribute a new tool to the Computer Use Demo, a quickstart in Anthropic's anthropics/claude-quickstarts repository.

**Weighing the idea.** Maintainers assess new features on six criteria, so the developer asks six questions. Does it adhere to the coding standards? Is it easy to use as a reference implementation? What is the user experience? Does it apply to a wide audience of developers? Does it minimize third-party dependencies? Does it avoid promoting a product or service? To discuss the idea first, the developer opens a GitHub issue, as `CONTRIBUTING.md` invites.

**Writing the class.** The tool inherits from `BaseAnthropicTool`, which every tool must do, and implements two methods, `__call__` and `to_params`. For results, the developer picks whichever of `ToolResult`, `CLIResult`, or `ToolFailure` is appropriate. Errors are handled with the `ToolError` and `ToolFailure` classes. Structured data goes in dataclasses modeled on the examples in `tools/base.py`, and any new interface is defined as an abstract base class (ABC).

**Testing.** New tools need comprehensive tests. The developer adds them under `tests/`, following the patterns in `tests/tools/` and using pytest fixtures where appropriate, then runs `pytest` and confirms that they pass in async mode as configured in `pyproject.toml`.

**Documenting.** The tool's parameters and return types are documented, and each public class and method gets a docstring. A simple function needs one concise line. A complex one gets a brief description, its arguments and return value when those are not obvious, and important notes about behavior. The developer also documents the new feature and keeps README.md up to date.